"Prioritize" is Part III of the "Mapping automation opportunities" exercise in Claude Academy's course AI Fluency for Small Businesses. The learner chooses one task from the "AI can handle" or "AI can assist" categories, picking the one that would save the most time if automated. A brief sentence then explains why that task is the top priority, considering time saved, frequency and how straightforward the automation would be.